# Glossary: six terms behind Claude's MCP connector

**Model Context Protocol (MCP) server.** A service that offers tools. Claude can call those tools once the server is attached to a request.

**MCP connector.** A beta feature of the Messages API that reaches a remote MCP server directly, so the developer writes no MCP client. It works only with servers that are publicly exposed through HTTP. A local STDIO server cannot be connected directly.

**Transport.** The way the server is exposed over HTTP. The connector accepts two transports, Streamable HTTP and SSE. With either one, the server's `url` is mandatory and has to start with `https://`.

**Server definition.** One entry in the request's `mcp_servers` array. It holds the connection details, meaning the URL and any authentication, and it says nothing about which tools Claude may use.

**MCP toolset.** An entry of type `mcp_toolset` in the request's `tools` array. It is the other half of the pair, and it decides which of a server's tools are enabled and how they are configured. A toolset can enable every tool, allowlist a chosen few, or denylist the unwanted ones, and individual tools can carry their own custom settings. Each Messages API request sends the server definition and its matching toolset together:

```json
{
  "mcp_servers": [
    {
      "type": "url",
      "url": "https://example-server.modelcontextprotocol.io/sse",
      "name": "example-mcp",
      "authorization_token": "YOUR_TOKEN"
    }
  ],
  "tools": [{"type": "mcp_toolset", "mcp_server_name": "example-mcp"}]
}
```

**Authorization token.** An OAuth Bearer token for a server that requires authentication. It travels as the `authorization_token` string inside that server's definition, as in the fragment above.